**Queryable insights from H&E pathology slides**

Teams in clinical research, or in drug discovery and development, may want to ask questions of their H&E pathology slides. Turning such slides into queryable insights is the job of an Owkin AI agent named Pathology Explorer. For Claude users, the agent is powered by the Owkin connector, one of the integrations in Claude for Life Sciences.